To restate an instruction after tool output while preserving the Claude API prompt cache, an application only ever appends, keeping previous copies in the history. If no beta is enabled, the instruction goes in the user message that returns the results, as a `text` block behind the `tool_result` blocks. Where the `mid-conversation-system-clear-at-2026-08-21` beta is on, it goes in a fresh system message with `clear_at: "next_user_message"` after that user message. One exception covers both routes: on Claude Sonnet 5.5, do not repeat the reminder after every tool result, since that model can ignore it.